**Dynamic Client Registration in MCP (deprecated)**

OAuth 2.0 Dynamic Client Registration (RFC 7591) is one way for a Model Context Protocol (MCP) client to obtain a client ID. In the MCP authorization specification version 2026-07-28, authorization servers and MCP clients MAY support it, but it is deprecated. It is retained for backwards compatibility with authorization servers that do not support OAuth Client ID Metadata Documents, which clients and authorization servers SHOULD support.